Once a queue backlog clears, Sven's cleanup job at a newspaper's publishing platform should close the alarm that was raised earlier. By then the job no longer has the original description, hostname or seriousness level, and he wonders whether he must store and resend them.

He does not have to. The endpoint reference in the claude-tag-plugins pagerduty-api skill states that for `acknowledge` and `resolve` events sent to the PagerDuty Events API v2 endpoint `POST /v2/enqueue`, only `routing_key`, `event_action` and `dedup_key` are required. The `payload` object, which holds `summary`, `source` and `severity`, can be left out.

```json
{
  "routing_key": "<32-hex-char integration key>",
  "event_action": "resolve",
  "dedup_key": "..."
}
```

Sven keeps the incident's `dedup_key`, the key that groups events together, and sends it with `resolve`. An acknowledgement uses the same three fields with `acknowledge` as the action.